After a training session, an instructor finds practice uploads from the Claude Cookbook custom skills notebook sitting beside skills that colleagues rely on. Custom skills are packages of an organization's expertise for Claude. He wants the practice ones gone without touching the rest.

Custom skills can be removed from a workspace selectively. The notebook's Python helper `review_and_cleanup_skills` defaults to a dry run, which shows what would be deleted and removes nothing:

```python
review_and_cleanup_skills(client)                 # dry_run=True: preview only
review_and_cleanup_skills(client, dry_run=False)  # deletes
```

Here `client` is an `Anthropic` client. The helper picks out the notebook's skills by display name: "Financial Ratio Analyzer", "Corporate Brand Guidelines" and "Financial Modeling Suite". Other skills are only listed. Deletion with `dry_run=False` is permanent, so he reads the preview before running the second call.